Two self-hosted Claude Managed Agents servers at a podcast-editing company send model calls through one proxy. Both show up labeled `cma-server`, and the operator can't tell staging from production.

That label is what the server sends as `metadata.user_id` when `inference.metadata.user_id` is unset. Giving each deployment its own value separates them:

```yaml
inference:
  metadata:
    user_id: podcast-staging
```

The value is a single identifier sent with every model call, and the startup log prints it, so she can confirm it after a restart. The setting (`CMA_INFERENCE__METADATA__USER_ID` as an environment variable) applies to the `anthropic` and `foundry` providers, and to `gateway` with `format: anthropic-messages`.

Removing the field is not an option, because `metadata.user_id` can't be turned off. If the provider or a proxy rejects it, every model call fails, so her proxy has to accept the field.